**Is there any legitimate reason for Anthropic to send our Inference hooks server a request that isn't signed?**

Only one. A Claude Enterprise organization that enabled Inference hooks before a signing secret became required keeps sending unsigned requests until its administrator generates a secret. In that situation, let your AI security server accept unsigned requests only until the administrator confirms that the secret exists, and reject them from then on.

Everyone else should reject unsigned requests outright. Enabling Inference hooks requires a secret, and once an organization has one, Anthropic signs every request that it sends. The connection test is included, since the setup flow generates the secret before the first test runs.